During an online science fair on Zoom, Ms. Adeyemi hopes her two volunteer judges can wander between the student project groups as they like, and a few students ask to visit their friends' groups too. The Zoom plugin's breakout rooms reference sets out who may enter which breakout room, the smaller groups a host splits a meeting into. The host can join any room. Co-hosts can join rooms as well, with a condition: "Co-hosts can only join rooms assigned by host." Participants are not allowed to join any room at will. For the judges, this means Ms. Adeyemi, as host, has to assign them to the rooms they should visit, while she herself can drop into every room.